Leadership on an M&A deal gets at most 3-5 material findings, each in one paragraph explaining the issue, its importance to the deal and the response. Above them sit a status (On track / Issues identified / Material findings) and the share of the virtual data room, or VDR, reviewed so far. Below them come specific decisions, for example a walk-away trigger, indemnity ask or price adjustment, each tagged with a decider and a deadline, then "Since last brief". This layout is the exec-tier template of deal-team-summary, a skill in the corporate-legal plugin of Anthropic's claude-for-legal repository.